The `--bg and --print conflict` error in Claude Code (v2.1.198 or later) is fixed by removing one of the two flags. To keep the background session, drop `-p` or `--print`. Because `--bg` takes the prompt as its positional argument, this command is already complete:

```bash
claude --bg "<task>"
```

To run the prompt non-interactively and print the result, with no background session created, drop `--bg` instead:

```bash
claude -p "<task>"
```